**Q: I run shipping for a small importer and I'm brand new to Claude plugins. I saw Flexport's name in the Claude marketplace. What does that plugin actually help me do?**

According to its Claude marketplace listing, the Flexport plugin helps users with five kinds of work:

- searching logistics reference data
- tracking and browsing shipments
- reviewing quote requests and pricing
- requesting rates
- creating freight bookings

The first three are about finding and reviewing information, while the last two involve taking an action: asking for a rate or making a booking. The listing names 16 tools, among them `network_search_ports`, `browse_shipments`, `rates_get_quote_details`, `rates_request_rate` and `rates_instant_book`.